**Q: Invention disclosures keep piling up on my desk. Is there anything in the claude-for-legal IP Counsel Plugin that gives them a first look?**

There is a command for exactly that:

```
/ip-legal:invention-intake [disclosure]
```

You pass it the disclosure, and it runs a first-pass screen on six points: novelty, obviousness, §101, bar dates, detectability and strategic value. The result is an initial screen and, like every output of the plugin (`ip-legal`), a draft for attorney review rather than a legal conclusion. It also stops short of patent claim drafting, which the plugin does not do.